# Problem: the Programs page has no EFS entry

**Symptom.** An administrator opens the Programs page in the Claude Console (platform.claude.com/settings/programs) to accept the terms for Enterprise Frontier Safeguards (EFS), and **Enterprise Frontier Safeguards** is not shown.

**Background.** EFS is Zero Data Retention for organizations that use Claude's most capable models, such as Claude Fable 5.2, and only eligible organizations can have it. Anthropic retains no prompts or responses under EFS. Sealed Safety Data, the encrypted prompts, responses, and model reasoning, goes to storage that the customer owns. EFS is in beta and is provided under the organization's agreement with Anthropic, for example the Commercial Terms of Service, the Service Specific Terms, and the Internal use only terms.

**Check the platform first.** Customers on Amazon Bedrock get EFS access through AWS. Customers on Claude Models on Google Cloud (Google managed) get it through their Anthropic account team.

**Resolution on Claude Platform, for the organization's own use.**

1. Apply for Enterprise Frontier Safeguards.
2. Wait for Anthropic to confirm that the organization is eligible.
3. Have an Organization Admin accept the terms from the Programs page.
4. Follow the EFS setup guide for the platform.

Accepting the terms on Claude Platform gives access only to organizations that don't process protected health information (PHI).

**Related pitfall.** Accepted terms do not put a workspace on EFS while that workspace stays on Anthropic-managed storage. Anthropic stores encrypted copies of such a workspace's prompts and responses, so it isn't on EFS. A bucket owned by the customer is required.